An engineer who just joined a warehouse-scheduling company tries to ask for more Claude throughput. He has the Admin role, and his IAM principal has both `aws-external-anthropic:ListAccountRateLimitIncreaseRequests` and `aws-external-anthropic:CreateAccountRateLimitIncreaseRequest`. The **Rate limits** page still shows **Contact sales**.

With permissions ruled out, he should check how the organization is configured. On Claude Platform on AWS, the **Request higher limits** form is closed to organizations that have HIPAA readiness enabled, a Zero Data Retention (ZDR) arrangement, or customer-managed encryption keys (CMEK) turned on. Even with both IAM actions, they see **Contact sales** or get an error when sending.

The route for them is to send the same details (models, peak tokens per minute, reason, expected monthly spend, contact email) to their Anthropic account representative or Anthropic support at support.claude.com. Any other organization may use that route as well.